**Worked example: following one remote user through the subscription map**

For lifecycle management, the Zoom plugin's skill for the Zoom Video SDK for Windows recommends recording video subscriptions in a map from user to canvas. A helper controls what enters it, with `videoWindow_` as the `HWND` that shows video:

```cpp
std::map<IZoomVideoSDKUser*, IZoomVideoSDKCanvas*> subscribedUsers_;

void SubscribeToUser(IZoomVideoSDKUser* user) {
    if (!user || subscribedUsers_.find(user) != subscribedUsers_.end())
        return;

    IZoomVideoSDKCanvas* canvas = user->GetVideoCanvas();
    if (canvas) {
        ZoomVideoSDKErrors ret = canvas->subscribeWithView(
            videoWindow_,
            ZoomVideoSDKVideoAspect_PanAndScan,
            ZoomVideoSDKResolution_Auto
        );

        if (ret == ZoomVideoSDKErrors_Success) {
            subscribedUsers_[user] = canvas;
        }
    }
}
```

Suppose a remote participant enters the session.

**Join.** `onUserJoin` receives a `userList` and iterates it with `GetCount()` and `GetItem(i)`. It compares each entry with `myself`, taken from `sdk->getSessionInfo()->getMyself()`, because the current user must always be left out of remote subscriptions. The participant passes `if (user != myself)` and goes to `SubscribeToUser`. An entry is stored only if the call returns `ZoomVideoSDKErrors_Success`.

**Video status change.** `onUserVideoStatusChanged` makes the same comparison, skips the current user, and calls `SubscribeToUser` again for each other listed user. If the participant is already in the map, the helper returns early. If not, it attempts the subscription.

**Departure.** `onUserLeave` looks the participant up, calls `canvas->unSubscribeWithView(videoWindow_)`, and erases the entry.

**End of session.** `onSessionLeave` calls `unSubscribeWithView` on every canvas still tracked and finishes with `subscribedUsers_.clear()`.